Extending a Zoom General App's use of Realtime Media Streams (RTMS) from meetings to webinars means adding four more scopes; an app that never touches webinars leaves them out. Webinar audio uses `webinar:read:webinar_audio`, webinar video uses `webinar:read:webinar_video`, the webinar transcript uses `webinar:read:webinar_transcript`, and webinar chat uses `webinar:read:webinar_chat`. The Zoom plugin's `zoom-rtms` skill in anthropics/knowledge-work-plugins lists them after the four meeting scopes.